**Q: Variant has no mass value. What happens in the trade study?**

It goes unscored on that criterion. In the claude-for-manufacturing plugin's variant manifest contract, `properties` holds the values the model could compute for a variant, each with its unit:

```yaml
properties:
  mass: { value: 0.412, uom: kg }
  volume: { value: 152.6, uom: cm3 }
```

When one of those values is absent, the `trade-study-report` skill reports the option as unscored on that criterion and never treats the value as zero. A variant with `mass: 0` would read as massless rather than unmeasured, and it would win a lower-is-better weight criterion outright.